`usage`, the object returned with a Claude API response, holds the fields that settle whether prompt caching is working: `cache_creation_input_tokens` (tokens written to the cache), `cache_read_input_tokens` (tokens served from it) and `input_tokens` (tokens processed uncached). No other signal counts as ground truth, since a cache miss produces no error. Looking at these fields during initial setup is not enough. They need another look each time the code that assembles the prompt is changed.